A product manager experimenting with an AI mail client at home says in the chat, "I keep clearing out the same newsletters and passing bug reports to the same team." He wonders whether repeated chores like these are what the app's shortcut builder is meant for.

They are. The action-creator skill in Anthropic's Email Agent Demo lists four cases for its use. The user wants reusable actions for their specific workflows ("I often need to send payment reminders to ACME Corp"). The user wants one-click operations for their vendors or customers ("Forward bugs to engineering team"). The user wants to automate repetitive email tasks with their specific context ("Archive newsletters from TechCrunch/Morning Brew"). Or the user wants personalized email management tools for their business processes. His two chores match the second and third examples closely.